Capital letters, spaces and underscores are all off limits when labeling an Agent Skill for Claude, since the permitted characters are lowercase letters, numbers and hyphens and nothing else. A label like `form filler` or `form_filler` fails that rule, whereas `form-filler` satisfies it. The value also has to fit within 64 characters and stay clear of XML tags and reserved words. These restrictions govern the required `name` field in the YAML frontmatter of `SKILL.md`.